Seeing what Anthropic has approved for your organization requires `GetAccountPrograms`. Reading the organization's policy for new workspaces requires `GetAccountWorkspacePolicy`, and editing it requires `UpdateAccountWorkspacePolicy`. Changing the Compliance API setting depends on `UpdateComplianceSettings`. None of these four tasks concerns a single bucket, yet a policy you write for Enterprise Frontier Safeguards setup on Claude Platform on AWS (beta) should allow all four `aws-external-anthropic` actions, scoped to `Resource: "*"`, alongside the storage destination actions.